A Claude API response body with `"type": "rbac_group_member"` describes a User's membership in an RBAC Group. In the API reference example, such a body also carries `user_id` for the User, `rbac_group_id` for the group, an `email` such as `"user@example.com"`, and a `created_at` timestamp such as `"2024-10-30T23:58:27.427722Z"`. This is the HTTP 200 response shown for Add RBAC Group Member, the beta endpoint that Claude Enterprise organizations call to add a User to a group.